**Q: Two laptops, same bogus `ANTHROPIC_PROFILE` value. On one, `ant` reports an error. On the other it says nothing about the profile and sends the request. How come?**

Compare the versions of Anthropic's `ant` CLI, then the environments.

From 2.17.0, an `ANTHROPIC_PROFILE` that names a missing profile is an error, unless `ANTHROPIC_API_KEY` or `ANTHROPIC_AUTH_TOKEN` is set. A 2.17.0 or later install that doesn't fail therefore has one of those variables exported.

Before 2.17.0, `ant` skips the missing profile with no note, and it doesn't try the active profile either. With no key, token, federation or platform settings present, the request goes out with no credential at all.

Correct the name using `ant profile list`, or create the profile with `ant auth login --profile <name>`.